Frontmatter booleans in skills and plugins accepted more spellings as of Claude Code 2.1.218, released July 22, 2026. Alongside `true` and `false`, the release added `yes`, `no`, `on`, `off`, `1` and `0`. Matching was case-insensitive, so `Yes` and `OFF` were valid too. This skill frontmatter uses one of the added values for the `background` boolean:

```yaml
---
context: fork
background: no
---
```